`results.jsonl` and the `traces/` files fail in different ways when they are absent from a variant directory of the claude-api skill's eval report. With no `results.jsonl`, the file of per-case scores, perf and tags, the report has no data for that variant. With no `traces/<id>_rep<k>.json` files, the per-case transcripts, the report offers no click-through, and the Claude app's behaviour on individual cases cannot be audited.